**The `pause_turn` handling loop for Agent Skills**

The `pause_turn` loop resumes long-running Agent Skill operations that the Claude Messages API has paused. It is bounded by a retry count and exits once `stop_reason` is anything else. Each pass appends the response content as an assistant message and calls the API again in the same container. In this Anthropic Python SDK code, `response` and `messages` come from the first request:

```python
max_retries = 10
for _ in range(max_retries):
    if response.stop_reason != "pause_turn":
        break

    messages.append({"role": "assistant", "content": response.content})
    response = client.messages.create(
        model="claude-opus-5-6",
        max_tokens=4096,
        container={
            "id": response.container.id,
            "skills": [
                {
                    "type": "custom",
                    "skill_id": "skill_01AbCdEfGhIjKlMnOpQrStUv",
                    "version": "latest",
                }
            ],
        },
        messages=messages,
        tools=[{"type": "code_execution_20250825", "name": "code_execution"}],
    )
```